**How to take a request or an agent out of fast mode for Claude Opus 5.6**

Fast mode is requested with `speed: "fast"`. These steps apply to code that uses it on Claude Opus 5.5 or Claude Opus 5.

**Start with availability.** Claude Opus 5.6 has fast mode on Claude Models on Google Cloud (Anthropic managed) and on Claude Models on Google Cloud (Google managed). Check your own case before switching, because a Claude Opus 5.6 request that asks for fast mode where it isn't available returns an error.

**Pick a path where it's missing.** Either use Claude Opus 5.5 or give up fast mode and run Claude Opus 5.6 at standard speed. The rest of this guide follows the second path.

**In the Messages API,** delete the parameter. This Claude Opus 5.5 request:

```json
{
  "model": "claude-opus-5-5",
  "max_tokens": 4096,
  "speed": "fast",
  "messages": [{ "role": "user", "content": "..." }]
}
```

becomes:

```json
{
  "model": "claude-opus-5-6",
  "max_tokens": 4096,
  "messages": [{ "role": "user", "content": "..." }]
}
```

Then look at the headers. If the code sends the `fast-mode-2026-02-01` beta header, remove it along with the parameter. The C# and Go SDKs call the parameter `Speed`.

**In Claude Managed Agents,** the setting is part of the agent's configuration. Find the agent's `model` object and remove `speed` from it. With the C# and Go SDKs, the object is `Model` and the field is `Speed`. The agent then runs Claude Opus 5.6 at standard speed.